A Flutter app built on the Zoom Video SDK should get its session tokens from a server, and those tokens should be short-lived. Every parameter used to join a session is to be validated ahead of the SDK call, and the SDK secret never goes inside the app bundle. Together these three rules form the security baseline that closes the Flutter setup guide in the Video SDK skill of the Zoom plugin for Claude.